An on-call engineer for a support chatbot wants her logs to record the same fields for every failed Claude API call. She wonders what happens when a response leaves one of those fields out.

In the Anthropic SDK for TypeScript, API failures are thrown as `APIError` or a subclass. `APIError` has members for the properties every error body shares, and a member is `null` when the body lacks that property. Her logging code should therefore expect `null` values.

With error codes, which name a specific failure where the API spec declares them, `APIError` has two more members: `errorCode` and `details`. The class for a specific code narrows those two members. If she handles the general `APIError`, she gets them in their broad form; if she handles the class for one code, `errorCode` and `details` have that code's narrower types.